`display_pdf` should be called once per document, according to the view-pdf skill in Anthropic's pdf-viewer plugin. The call returns a `viewUUID`, an identifier for the opened viewer, and the skill tells Claude to pass that value to every later call of the `interact` tool. A second `display_pdf` call creates a separate viewer, and `interact` calls made with the new UUID will not reach the viewer the user is looking at.